# Questions and answers: long sessions and repeated explanations in Claude Code

**My Claude Code session has run for a long time. Do I need to manage the context window?**
No. Claude Code compacts the conversation automatically before the context window fills up, which lets a long session keep going without your intervention.

**My task has several unrelated parts. Will they clutter the conversation?**
Claude can delegate independent work to subagents. That work runs in parallel while the main conversation keeps its focus.

**Why does Claude work out the same fact again at the start of every session?**
Repeated rediscovery indicates that Claude lacks information it cannot get from reading the repository. The fix is to tell Claude what it can't see.

**Claude built something different from what I pictured. Is that a separate problem?**
It has the same cause. What you had in mind was not available from the code, so supplying the missing information is the remedy here as well.

**Once I write something down, will Claude always act on it?**
Usually, but not with certainty. Anything you write for Claude to read, whether a prompt, the `CLAUDE.md` instruction file or a skill, is a non-deterministic instruction. Claude, the model, reads it and decides what to do with it. Strong wording does not create a guarantee.

**Is writing things down still worthwhile?**
Yes. Written instructions suit information that Claude is missing, such as a deploy process that lives in someone's head, since Claude normally follows what it is given.